**Three block types for reporting browser outcomes**

Whatever an application wants to tell Claude about a browser action has to fit one of three forms. Words go in `text`, pictures go in `image`, and information about tabs or downloads goes in `browser_state`. No other content block type is allowed in the reply. This restriction covers every member `tool_result` of the Claude API's browser use tool, from `navigate` and `left_click` to `screenshot`.